Residents use a civic-tech site to question years of town council minutes. Its upload page shows a progress bar for "how much the model can read at once," and the bar fills at 750,000 words, a number copied from an older project.

That bar represents the context window, which is measured in tokens, and the conversion to words depends on the tokenizer. On the current tokenizer, introduced with Claude Opus 4.7, 1M tokens holds roughly 555k words, or 2.5M Unicode characters. The figure of about 750k words per 1M tokens applies only to models that came before that tokenizer. For a smaller reference point, 200k tokens is roughly 150k words.

For a model such as Claude Haiku 5.5, with a 1M token window and the newer tokenizer, the bar should fill near 555,000 words or 2.5 million characters. These conversions are rules of thumb.